**Two techniques for steering Claude Fable 5.1's writing: name the fault, or show the answer**

Writing problems in Claude Fable 5.1's output respond to two different kinds of prompt.

**Naming the fault** suits density. Claude Fable 5.1 uses few stock phrases and seldom leaves jargon unexplained, but its sentences can run longer and its paragraphs break less often than Claude Fable 5's. The remedy defines an anti-pattern called mannered prose, in which metaphor and flourish stand in for direct statement. A mannered writer turns "a parameter worth varying" into "a dial worth turning." The definition gives two costs: the reader has to work harder, and metaphors bring connotations that the writer never chose. It ends by asking for the literal phrase whenever one is available. Place it in a user message if you can, or else in the system prompt. One line also tends to work:

```text
Please remove all mannered prose.
```

**Showing the answer** suits quotation. When summarizing documents, Claude Fable 5.1 is more likely than Claude Fable 5 to reuse the original wording with nothing marking it as quoted. Here the system prompt gets one complete example in three parts: the user's request, a correct response, and a sentence on why it is correct.

Anthropic's sample compares how two news outlets covered a bridge closure. Its `<rationale>` opens with "CORRECT:" and lists what the response does well. It is arranged by points of agreement and difference, where a weaker answer would walk through each article. Each outlet gets one or two sentences of indirect speech. A single short phrase, "entirely foreseeable," appears as a marked quote, and all other claims are reworded. The response remains specific and complete.